A post has to pass two tests to enter the weekly digest of one Claude Managed Agents quickstart: it must fit the topic that the agent was given, and it must lie within the lookback window, which spans 7 days unless another length is supplied. Candidates come from high-signal blogs (OpenAI, Anthropic, DeepMind, the well-known substacks) and from arXiv, Hacker News and lobste.rs. These rules make up the search step that opens the Field monitor prompt.